Go LSP (gopls) activates its language server automatically. After the plugin has been installed in Claude Code, gopls, the official Go language server that the plugin integrates, switches on for `.go` files by itself. Installation of the plugin is the condition for this automatic activation.